**Design Review: Two Proposed Features on the Claude API**

Both proposals below involve user tasks that Claude cannot complete in a single request, so each needs one of the two strategies meant for that situation, a workflow or an agent. A workflow is a predetermined series of calls to Claude. An agent gives Claude a goal plus a set of tools and expects Claude to figure out how to complete the goal with them.

**Proposal A: "Build it as an agent."** The screen offers users three fixed actions, and the author's write-up lists the exact steps that Claude should follow for each one.

*Reviewer:* I would change this to a workflow. You meet both conditions that favor one. You can picture the exact flow that Claude should go through to solve the problem, and the app's UX constrains users to a set of tasks. One of those alone would justify a workflow.

**Proposal B: "Build it as a workflow."** Users type whatever they want done, and the author notes that the team does not yet know which tasks will come in or what parameters they will carry. The prototype gives Claude several tools and lets it work out how to finish each request.

*Reviewer:* The label is wrong, but the prototype is right. Providing tools and leaving Claude to work out how to complete the task is building an agent, so that is what you have. Keep it that way, because an agent is the choice when you are not sure exactly what task or task parameters you will give to Claude.